**To match our naming convention, I swapped in a different S3 bucket name before running the EFS setup command. Test setup now fails on the verify role. Is rerunning the original command the fix?**

A changed bucket name is a case for your Anthropic account team, so tell them what happened. With customer-owned storage for Enterprise Frontier Safeguards (EFS, in beta), the command from the Claude Console's **Connect storage** dialog has to be run exactly as shown, so that the external ID and role names are right. When **Test setup** reports "Anthropic could not assume the verify role", the remedy depends on which value you edited. Running the dialog's command again is the first step for a changed organization ID. For an edited bucket name, the step is to report it to the account team.